**Q: We're importing existing External Storage into Terraform with the Anthropic provider. Import activates it the same way a create does, correct?**

It doesn't. The Anthropic Terraform provider treats the two paths differently. A create of `anthropic_beta_external_storage` also activates the storage, which is the moment Anthropic checks the bucket in your organization's cloud account. For imports, the provider's documentation says: "Terraform doesn't activate storage that it imports."

Bringing External Storage under Terraform's management through an import is therefore not a way to activate it. Activation by Terraform goes with creating the storage, and only in that case does the apply include Anthropic's check of the bucket.